The environment of a Claude Tag channel is the sandbox that Claude works in, and its network access setting is the fallback for requests that no domain entry (host allow or block rule) or credential matches. Agent Proxy, Claude Tag's network layer, follows that setting with one exception. If an entry names the host and allows only some methods, which is the default, or only some paths, Agent Proxy refuses unmatched requests to that host. The Claude Tag API is in beta for Claude Enterprise organizations.